**Can I choose the tool name Claude sees without renaming my Java class?**

*Our codebase calls it `WeatherLookupTool`, but I'd like the tool to be `get_weather`.*

Yes: put `@JsonTypeName` on the class. By default, the Anthropic Java SDK names a class-based tool by converting the class's simple name to snake case, which would give you `weather_lookup_tool`. With the annotation present, the SDK takes your value as written and applies no conversion.

```java
@JsonTypeName("get_weather")
@JsonClassDescription("Get the weather in a given location")
static class WeatherLookupTool {
    public String location;
}
```

Register it with `addTool(WeatherLookupTool.class)` on the beta `MessageCreateParams` builder. Any code comparing `toolUseBlock.name()`, the name on a tool call from Claude, should then look for `"get_weather"`.